A bug in a brewery's fermentation-log reader went unseen for a week, because the developer had wrapped the lookup function and the reply together in one catch-all handler. When following dynamic workflow runs in Claude Managed Agents (beta), the error to tolerate here is a bad request on the reply, which the server can return after archiving the thread that called the custom tool. The tool function therefore runs before the `try`, and the `try` holds only the `send`. In Python:

```python
result = call_tool(event.name, event.input)  # your function, outside the try
try:
    client.beta.sessions.events.send(
        session.id,
        events=[{
            "type": "user.custom_tool_result",
            "custom_tool_use_id": event.id,
            "content": [{"type": "text", "text": result}],
        }],
    )
except anthropic.BadRequestError as error:
    print(f"Answer to {event.name} refused: {error.message}")
```

TypeScript gets the same narrow catch by rethrowing everything else: `if (!(error instanceof Anthropic.BadRequestError)) throw error;`.